**`"project"` and `"local"` setting sources in the Claude Agent SDK**

In the Claude Agent SDK for Python, `"project"` and `"local"` are two values accepted by the `setting_sources` option of `ClaudeAgentOptions`. `"project"` loads `.claude/settings.json`, the version-controlled and team-shared file, along with shared settings, CLAUDE.md and slash commands. `"local"` loads `.claude/settings.local.json`, a gitignored file for local settings. The Claude Cookbook's chief of staff agent configures its hooks in that local file. A third value, `"user"`, loads the global user settings in `~/.claude/settings.json`.

```python
ClaudeAgentOptions(
    cwd="chief_of_staff_agent",
    setting_sources=["project", "local"],
)
```